Ask Claude in the Claude for Government admin portal reads further into the open organization when an administrator's question calls for more than the role, organization name and saved settings that come with every question. In that case Claude reads the organization's members and their access, seat tiers and their names, seats, usage, limits, credits, and **Readiness** steps.